A finance colleague may need to work with billing in a Claude Enterprise organization while having no reason to become an Owner. A custom role handles this by granting access to a single administrative area. In the role editor, the admin opens the Permissions tab and picks Can view for read-only access, Can manage for read and write access, or No access to keep an area hidden. These grants are called admin permissions, and the colleague's role must be set to "Custom" for them to take effect.